**Token counts that look too small**

A research engineer runs a literature-review agent that hands much of its reading to subagents. The token totals in his spreadsheet seem far too low for the work done.

He is reading the `usage` dict on the Python Agent SDK's `ResultMessage`. Its keys, when present, are `input_tokens`, `output_tokens`, `cache_creation_input_tokens` and `cache_read_input_tokens`. The dict covers the main agent loop only: subagent calls and other nested or auxiliary model calls are excluded. In streaming input mode its values are per-turn. For token and cost accounting, `model_usage` on the same message is the preferred field, because it includes subagents.

```python
def compare(msg):  # msg is a ResultMessage
    main_only = (msg.usage or {}).get("output_tokens")
    with_subagents = sum(u["outputTokens"] for u in (msg.model_usage or {}).values())
    return main_only, with_subagents
```